# How to trace a change to a memory using `anthropic_beta_memories`

The `anthropic_beta_memories` data source in the Anthropic Terraform provider (public beta) returns a memory store's memories in its read-only `items` list. Several attributes of an item help establish whether a memory changed, when it changed and who changed it.

1. **Identify the memory by `id`.** This unique `mem_...` value stays the same if the memory's path changes, which makes it the stable reference. The same ID is what you pass to retrieve, update or delete the memory.

2. **Compare hashes.** Take the UTF-8 bytes of your local copy, compute their SHA-256 digest in lowercase hex, and compare the 64 characters with `content_sha256`. The server does not normalize content, so the same bytes yield the same digest on both sides. The attribute is populated whichever `view` is used. The hash can also serve as the value of a `content_sha256` precondition when updating.

3. **Read the timestamps.** `updated_at` gives the time of the last change and `created_at` the time of creation, both in RFC 3339 format.

4. **Find the current version.** `memory_version_id` holds the `memver_...` ID of the memory version containing the memory's current content. No flag on a memory version marks it as the latest, so compare version IDs against this field.

5. **Find the author.** On the memory version that `memory_version_id` references, look at `created_by` to see who made the change.